**Telling the identity provider who the token is for**

Zofia, an infrastructure engineer at a robotics startup, needs access tokens issued with her LLM gateway as their audience. Her identity provider supports RFC 8707, and it isn't Microsoft Entra ID.

Claude Desktop on third-party (3P) offers the `resource` attribute in the `inferenceGatewayOidc` object. It sets the access-token audience of the gateway or proxy, as an https URL or an AD FS relying-party identifier:

```
bearerTokenType: "access_token"
resource: "https://llm-gateway.example.com"
```

It belongs only with `bearerTokenType` set to `access_token`, and only with an identity provider that supports RFC 8707. For Entra ID it stays unset. Zofia warns her colleagues ahead of time, because users must sign in again after `resource` changes. The `inferenceGatewayOidc` key itself is deprecated in favor of `inferenceIdpOidc`, but it keeps working with no end date set.